**Organization settings > Connectors** in claude.ai is where an Owner performs the second step of the leak response for a research preview MCP tunnel bannered "This is a beta tunnel" in Claude Enterprise. There, the Owner removes each custom connector that points at the tunnel domain. The step comes after each active Tunnels API key has been revoked with **Manage keys**, under **Tunnels API** on the **Tunnels** page. It comes before the tunnel is archived, which is permanent.